`tool_name_conflict`, `tool_reference_unresolved` and `available_tools_limit_exceeded` are HTTP 400 codes about tools in a Claude Messages API conversation. `tool_name_conflict` means a tool made available in `messages` takes a name already held by an available tool of another kind or of another MCP server. `tool_reference_unresolved` means a tool change or MCP tool listing references a tool or MCP server that is not defined at that position in the conversation. `available_tools_limit_exceeded` means the tools available after a message exceed a limit on their number or size.